# Timeline of copyright years: fonts and Pillow in the anthropics/skills notices

The THIRD_PARTY_NOTICES.md file in Anthropic's anthropics/skills repository names 27 fonts under the SIL Open Font License v1.1 and names Pillow 11.3.0 under the MIT-CMU License (HPND). This timeline orders those entries by the years in their copyright lines. Five fonts carry a Reserved Font Name, which is a name specified as such after the copyright statement, and these are marked below.

- **1995-2011:** Fredrik Lundh and contributors hold copyright in Pillow.
- **1997-2011:** Secret Labs AB holds copyright in Pillow.
- **2001:** Silkscreen has the earliest year among the fonts.
- **2010:** Jeffrey A. Clark and contributors hold copyright in Pillow, and the font Nothing You Could Do has the same year.
- **2011:** This year covers Erica One (reserved name "Erica One"), Italiana ("Italiana"), Lora ("Lora") and Poiret One.
- **2012:** The entries are Arsenal SC and Libre Baskerville (reserved name "Libre Baskerville").
- **2016:** Smooch Sans is the only entry.
- **2017:** IBM Plex Mono is copyright IBM Corp., with the reserved name "Plex".
- **2018:** Crimson Pro is the only entry.
- **2019:** Big Shoulders, Jura and Work Sans share this year.
- **2020:** DM Mono and JetBrains Mono are listed.
- **2021:** Outfit and Pixelify Sans are listed.
- **2022:** Bricolage Grotesque, Gloock and Instrument Sans share this year.
- **2023:** The entries are Tektur and Young Serif.
- **2024:** Boldonse, Geist Mono and Red Hat Mono share this year.
- **2025:** National Park has the latest year among the fonts.